**When standard input carries the credential, not the body**

The `ant` CLI can accept a Claude API request body as a JSON or YAML document on standard input, but not in a command that reads its credential from there. Reading a credential this way takes all of standard input, so such a command passes its request body through flags. The flag depends on the kind of secret. A bearer token uses `--auth-token-stdin`, as shown below with an example file, and an API key uses `--api-key-stdin`.

```bash
ant models list --auth-token-stdin < token.txt
```